An architecture studio pitches clients with a slide deck, a Word proposal and a PDF leave-behind. Its developer is setting up an agent to produce all three from project notes, and the studio has also packaged its house style as a skill of its own.

Claude Managed Agents supplies four prebuilt skills for jobs that produce office artifacts: `xlsx`, `docx`, `pptx` and `pdf`. This job matches three of them, so the agent config gets `pptx` for the deck, `docx` for the proposal and `pdf` for the leave-behind. If clients later want a cost spreadsheet, `xlsx` joins the list. The house-style skill is a custom skill, which is referenced by its `skill_id`.

A session can carry up to 500 skills. That ceiling counts prebuilt and custom skills together, so the studio's four leave plenty of room.